A volunteer at a community theater types what the actors say so that remote viewers on Zoom can read along. She uses a small Windows app that a friend built, and one evening none of her lines go out.

The captions guide for the Windows Zoom Meeting SDK, part of the Zoom plugin in anthropics/knowledge-work-plugins, explains the likely cause. Typed captions are sent with `SendClosedCaption()` on the `IClosedCaptionController`, and the call only works if the user has been assigned the closed caption (CC) privilege. The guide's example, where `g_captionController` holds that controller, reads `SDKERR_NO_PERMISSION` as lacking permission to send captions:

```cpp
SDKError err = g_captionController->SendClosedCaption(captionText);
if (err == SDKERR_SUCCESS) {
    std::cout << "Caption sent" << std::endl;
} else if (err == SDKERR_NO_PERMISSION) {
    std::cerr << "No permission to send captions" << std::endl;
}
```

The host grants the privilege with `AssignCCPrivilege(userId, true)`.